For per-host `node_*` metrics, or for `container_resources_*` metrics broken down by container and by service, the Better Stack plugin in the Claude marketplace includes ready queries. They apply to Better Stack Collector sources, meaning those for which the source tool shows the Platform "Collector". The listing labels these metrics queries "proven" and places them in the `collector-queries` skill.